**Exercise: predict what each environment does**

In each case a job calls the Claude API. `ANTHROPIC_PROFILE` is the environment variable that names a stored credential profile, and `ant` is the API's command-line tool. Decide the outcome before reading the answer.

**Case 1.** `ANTHROPIC_PROFILE=prdo`, a typo for `prod`. A current Anthropic SDK makes the call.
*Answer:* an error. Current SDKs don't fall through when the named profile is missing. The TypeScript SDK before 1.0 and the PHP SDK before 1.0 differ: they skip the missing profile.

**Case 2.** The same typo with `ant` 2.17.0, and no other credential variables.
*Answer:* also an error. It would not be one if `ANTHROPIC_API_KEY` or `ANTHROPIC_AUTH_TOKEN` were set.

**Case 3.** The same typo with an `ant` older than 2.17.0. A working active profile is on disk, and there is no key, token, federation variable or platform setting.
*Answer:* `ant` passes over `prdo` without any note, never tries the active profile, and sends the request carrying no credential.

**Case 4.** `ANTHROPIC_PROFILE=prod` is spelled correctly, and the job also exports `ANTHROPIC_API_KEY=""` to "switch the key off".
*Answer:* `ant` authenticates with an empty key. A set-but-blank variable still wins its slot ahead of the profile, so it must be unset.

**Case 5.** A container uses `ant` with Workload Identity Federation. The federation rule needs a workspace ID, `ANTHROPIC_WORKSPACE_ID` is exported, and no profile is selected.
*Answer:* the ID never enters the exchange. Set `workspace_id` in a federation profile and name that profile in `ANTHROPIC_PROFILE`.